**I keep mixing up the IP allowlist and "allowed websites" while setting up Claude Tag. Aren't they the same control?**

They guard one boundary from opposite sides. The IP allowlist lives on your service, your team maintains it, and it answers the question of which networks may reach that service. Allowed websites is a setting you configure on the connection in Claude, and it answers which hosts a credential may be sent to. Take an internal API that filters by source IP, with sessions in an Anthropic-hosted environment. Your team adds Anthropic's outbound IP addresses on the API so the requests are admitted, while the connection's allowed websites govern whether the credential can go to that API's host.